`yieldbook_cashflow` is the YieldBook tool used in step 4 of the `/review-fi-portfolio` command in the LSEG Financial Analytics Plugin, which Anthropic hosts in anthropics/financial-services. Claude is told to call the tool for each bond in the portfolio, combine the projected cashflows into a quarterly cashflow waterfall, and flag any periods in which maturities are concentrated. The waterfall later appears in the command's final report.